Next month's product launch has a date and little else. Kenji, a brand manager at a snack company, faces a blank document and a meeting where colleagues will ask who the campaign targets, which channels it uses, and how success gets measured.

Claude Cowork's Marketing plugin includes a skill for this stage, /campaign-plan. It generates a full campaign brief with objectives, audience, messaging, channel strategy, content calendar, and success metrics. Kenji adds the plugin and runs /campaign-plan in Cowork. Where an admin manages plugins, the Marketing plugin may not be available to him yet.

The same plugin has a separate skill for looking back at results, /performance-report, which covers key metrics, trends, wins and misses, and prioritized recommendations. When Kenji later recaps ad performance, the campaign brief belongs in the working folder alongside the platform exports.